**Five mistaken beliefs about oversized images and Claude's coordinates**

*"The Claude API refuses an image that is too big for the model."* The default is to downsize it. Claude's pixel coordinates then describe the smaller copy, which is the reason they may need rescaling.

*"So any size gets through."* Downsizing applies only inside the API's request limits. An image beyond them, such as one over 8,000 px on its longest side, fails the request with a validation error. An image block that sets `"transformations": {"oversized_image": "error"}` has also opted out, and it is rejected whenever it would have been resized.

*"Screenshots returned to Claude's tools are shrunk like other images."* The computer use and browser use toolsets are an exception. When a screenshot or zoom image in a `tool_result` exceeds the model's limits, the API answers with a validation error. Your application shrinks the image first and scales Claude's coordinates back to the screen's dimensions afterward.

*"Rescaling works for every input."* It is the fallback for images you cannot resize before upload, for example files delivered by an upstream system you can't modify. The calculation starts from the pixel width and height of the uploaded image. PDF uploads are excluded, since their pages are rasterized server-side at dimensions outside your control.

*"A wrong setting would raise an error."* Recovering the size Claude processed requires the edge and token limits of the resolution tier of the model you called: 1568 and 1568 for the standard tier, 2576 and 4784 for the high-resolution tier. The other tier's numbers still produce an answer. The recovered dimensions are simply wrong, and every converted coordinate moves without any warning.